A print-on-demand shirt shop is about to bring its mockup agent back after twelve days offline. The developer plans to switch it on at lunch, restart the server for an unrelated change, and download the old mockups in the evening.

That order puts the mockups at risk. In self-hosted Claude Managed Agents on Docker Compose, the check for idle `/workspace` volumes, which hold session files, runs hourly or at a restart. Idle time can keep counting during a pause, and the next check after the unpause can delete any volume that is past the idle limit. With the default of 7 days for `CMA_SANDBOX_WORKSPACE_KEEP` in `.env`, twelve days is over the limit.

The developer should copy the mockups before unpausing, or have an administrator reset idle time with no-change update session requests, sent while the agent is `paused` and just before the unpause.